Kwame administers Slack for an architecture firm with several workspaces. One project channel appears to take its on-or-off state for Claude from the channel's entry under a different workspace, and he needs to know which workspace that is.

The Anthropic Terraform provider's `anthropic_beta_claude_tag_slack_channel` data source, which reads a channel set up for Claude Tag, names the settings level behind each value in its `sources` block. Under `sources.enabled` and `sources.environment_id`, the `slack_grid_channel` level carries a nested, read-only `slack` block holding Slack's own identifiers for the channel under that other workspace. In `sources.enabled.slack_grid_channel.slack`, `channel_id` starts with `C` or `G`, such as `C0456EFGH`, and `workspace_id` starts with `T`, such as `T0123ABCD`. Kwame reads these two paths:

```
sources.enabled.slack_grid_channel.slack.channel_id
sources.enabled.slack_grid_channel.slack.workspace_id
```